# The Android Meeting SDK Pointer File in the Zoom Plugin

Anthropic's `knowledge-work-plugins` repository on GitHub contains a Zoom plugin under `partner-built/zoom-plugin`. It is a Claude plugin for planning, building and debugging Zoom integrations, and it is meant to route a user into the right Zoom references without making them read the whole documentation tree first.

One small piece of that routing is the file `skills/meeting-sdk/references/android.md`, titled "Meeting SDK (Android) Pointers." Its stated job is to provide a stable link target for questions about the Zoom Meeting SDK (software development kit) on Android. The file is short and mostly points elsewhere. Its "Start here" entry sends the reader to `../android/SKILL.md`.

The file records three questions as common on forums:

1. How to integrate the SDK with Gradle and resolve dependency conflicts.
2. How to implement a custom user interface (UI), as opposed to the default UI.
3. How to get access to audio, video or raw data.

The default UI appears again in the file's practical guidance, which tells developers to verify first that they can join a meeting with the default UI.

A second link in the guidance covers lookup work. For interface discovery and for version drift checks, the pointer file names `../android/references/android-reference-map.md`. The two Android links therefore have different roles: `../android/SKILL.md` is the general starting point, and the reference map is where to go to discover interfaces or check for version drift.